Leo's weather server runs fine from its own folder, yet it fails on a missing package when his chat program launches it. He has started copying the server's package list into the chat program's project to make it work.

The copying is not needed. When a Model Context Protocol (MCP) client launches a Python server that is a `uv` project, the server command should have the form `uv --directory <folder> run <file>`, so that the server runs with its own dependencies. With the Python client from the "Build an MCP client" tutorial (Python MCP SDK 2.4.0 or higher), Leo types:

```bash
uv run client.py uv --directory ./weather run weather.py
```

The first `uv run` starts the client. The second `uv` begins the server command. If the relative path `./weather` isn't working, an absolute path such as `/Users/username/projects/weather` can replace it.